**Organizing related plugin eval cases together**

Whatever sits inside a case directory is part of that one case. Its `graders/` folder and its fixture files are typical examples. This rule shapes how you organize a larger suite for `claude plugin eval` in Claude Code: to keep related cases together, place them under a parent folder that is not a case, meaning one without a `prompt.md` or `case.yaml` of its own. Nesting under such a non-case directory is how cases are grouped.